Schema URLs for validating Allotrope Simple Model (ASM) output with `jsonschema`, when schemas are available, are kept in `asm_schema_overview.md`, the reference for ASM structure. A question about where a type of field belongs is answered by `field_classification_guide.md`, and `flattening_guide.md` explains how flattening works. For the complete set of instruments and their Vendor enums, the file to open is `supported_instruments.md`. These documents are included in the `references/` folder of instrument-data-to-allotrope, a skill in the bio-research plugin of Anthropic's knowledge-work-plugins repository.